Setting, replacing and clearing the default Claude Code managed settings are all handled by one operation in Anthropic's beta organization API, and clearing is done with `null`. These defaults matter in `rbac_groups` mode, where they go to members outside every RBAC Group in `rbac_group_order`. The request is a POST:

```
POST /v1/organizations/claude_code/managed_settings/rbac_group_default
```

The operation's name is Update RBAC Group Default Claude Code Managed Settings.